# Briefing: What create-viz Covers

**Subject.** create-viz is a skill in the Data Analyst plugin, which Anthropic publishes in its knowledge-work-plugins repository on GitHub. Its job is to create publication-quality visualizations using Python.

**When to use it.** The skill's description lists converting query results or a pandas DataFrame into a chart, selecting a chart type for a trend or comparison, preparing a plot for a report or presentation, and making an interactive chart with hover and zoom.

**Range of charts.** The skill's chart guide goes well beyond basic plots. Geographic data is matched to a choropleth map, in which areas are shaded by value. A flow or process is matched to a Sankey diagram, and a matrix of relationships to a heatmap. For statistical questions, a histogram or box plot shows a distribution of values and a scatter plot shows correlation between two variables. Two variables compared over time go on a dual-axis line chart or a grouped bar chart.

**Position on pie charts.** When the goal is to show how parts make up a whole, the skill prefers a stacked bar or area chart. It advises against pie charts unless the data has fewer than 6 categories.

**Request options.** Users who need larger fonts and higher contrast can specify "presentation". Several charts can be requested in one go, with wording such as "create a 2x2 grid of charts showing...".